**How to run your first Claude Agent SDK demo**

Anthropic publishes a set of demo applications in the GitHub repository `anthropics/claude-agent-sdk-demos`. Each one shows a different way to build an AI-powered application with the Claude Agent SDK. They are meant for local development only, so run them on your own machine, and do not deploy them to production or use them at scale.

*Step 1: Check the prerequisites.* You need a runtime and a credential. The runtime is Bun, or Node.js 18+ as an alternative. The credential is an Anthropic API key, which you can get at console.anthropic.com.

*Step 2: Clone the repository and enter it.*

```bash
git clone https://github.com/anthropics/claude-agent-sdk-demos.git
cd claude-agent-sdk-demos
```

*Step 3: Change into one demo's directory.* Every demo has its own folder. For a newcomer, the natural choice is Hello World, a simple getting-started example written to help you understand the basics of the Claude Agent SDK:

```bash
cd hello-world
```

Other folders are entered in the same way, for example with `cd email-agent` or `cd excel-demo`.

*Step 4: Follow the README inside that folder.* Setup and usage instructions are specific to each demo, so the remaining steps for Hello World come from the README in `hello-world`. When you move on to another demo, read that demo's own README before running it.